After adding saved files to her eval traces, the developer of a restaurant-menu builder notices that the preview button beside Claude's markup has vanished. The menu now shows once, below the reply, and the code in the reply is just code.

The full report viewer of the `/claude-api hillclimb` workflow follows a rule of one slot per artifact. Normally, fenced `html`, `svg` or `json` blocks in an assistant turn's `content` get a "> Render" toggle. When a trace turn has `attachments`, the viewer suppresses that toggle for the fenced blocks in that turn's text.

The right setup is to put the output in `attachments` once and let the response text remain plain source:

```json
{"role":"assistant","content":"...","attachments":[{"kind":"html","ref":"v2/out/case_5.html"}]}
```

The suppression applies to the turn that has attachments. Assistant turns without them keep the toggle on their fenced blocks.